**`continuousAccessEvaluation` set to `disabled`**

Setting `continuousAccessEvaluation` to `disabled` on a local Microsoft 365 connector entry in `managedMcpServers` makes Claude Desktop on 3P keep standard Microsoft Graph tokens that last one hour. Revocation is then delayed: after an administrator revokes access in Microsoft Entra, it takes effect only when the current one-hour access token expires. The value is not the default, which is `enabled`. The field itself needs Claude Desktop 1.49585.0 or later.